An organization data export in Claude is a download of data for a whole organization, and it is restricted to one role on two plans. Only the Primary Owner of a Team plan or an Enterprise plan can run it. The feature is not meant for individual accounts: someone using Claude on a Free, Pro, Max, or Ultra plan who wants a copy of their data uses a different process, the personal Claude data export.